Halfway through a refactor in a café, Lena loses Wi-Fi. Her terminal session is linked to her phone, and her habit is to quit and start over whenever a connection breaks.

Quitting is unnecessary here. She turned on Remote Control in an interactive Claude Code session, which makes that local session reachable from claude.ai/code and the Claude mobile app. If the machine is awake but offline, she can keep working locally. As long as her terminal doesn't show a Remote Control failure, Claude Code keeps retrying and reconnects on its own when the network returns.

The terminal is the thing to watch. If it does show a failure, she waits until the network is back and then follows the steps to reconnect after a failure. This behavior belongs to interactive sessions; in server mode, started with `claude remote-control`, the process exits after roughly 10 minutes without a network.